The `usage` field on the Python Agent SDK's `TaskProgressMessage` and `TaskNotificationMessage` is a `TaskUsage`, which reports a background task's tool calls, elapsed time, and tokens. For a subagent, `total_tokens` covers a single API request. In a `TaskProgressMessage`, sent while the task runs, that is the subagent's latest request. In a `TaskNotificationMessage`, sent when the task ends, it is the final request.

```python
class TaskUsage(TypedDict):
    total_tokens: int
    tool_uses: int
    duration_ms: int
```